A strict MCP allowlist in Claude Code doesn't cut off the connection to a developer's editor. Some built-in servers load even when `allowedMcpServers` has no entry for them. In terminal sessions, Claude in Chrome is one of these. The server that Claude Code connects to while VS Code or a JetBrains IDE is running is another, and its name is `ide`. An administrator reviewing what an allowlist permits should count these servers as loading outside the list.